**Handling a chatbot form from first card to reply**

Handling a form with the Zoom Chatbot API takes three steps. It begins with sending the user a card that contains form fields, and it ends with checking the submitted inputs and answering in one of two ways: with an updated card or with a confirmation message. Between those two points, the integration receives a webhook carrying the submission, named `chat_message.submit`. This sequence comes from the form-submissions example in the team-chat skill of the Zoom plugin, a partner-built Claude plugin in anthropics/knowledge-work-plugins.